**Since Claude Fable 5 plans and reasons better, did Balyasny give it wider permissions than earlier models had?**

No. Charlie Flanagan, Chief AI Officer of Balyasny Asset Management, said security at the firm did not fundamentally change with Claude Fable 5, and that its controls had been a day-one priority. In the interview Anthropic published on September 17, 2026, he stated the rule directly: "A more capable model does not receive broader authority simply because it can reason or plan more effectively." At Balyasny, models can use only the tools and data sources approved for that user and task, and they cannot grant themselves more access. Investment judgment and accountability remain with people.